**We're migrating a feature from direct Messages calls to Claude Managed Agents. Does our `fallbacks` setup come along?**

It doesn't. Server-side fallback, which retries a classifier-refused request on another model inside one call, exists only on the Messages API. For Managed Agents, plan separate handling for a refused turn; Anthropic's Refusals and fallback guidance covers that case.

Whatever stays on the Messages API can keep using it on the two platforms that offer it: the Claude API and Claude Models on Google Cloud (Anthropic managed). It is in beta on both, and each request needs the `server-side-fallback-2026-07-01` beta. On a platform outside those two, client-side fallback, where the SDK performs the retry, is the option to use.